A Claude widget, one of the custom Home Screen widgets Anthropic announced in beta on December 14, 2026, is added on iPhone as follows. Touch and hold the Home Screen, then tap Edit > Add Widget > Claude. Swipe to Widgets and tap Add Widget. Finally, tap Choose and pick the widget you made with Claude.